Claude Code can build a startup's product marketing infrastructure, says Anthropic's Founder's Playbook, including interactive demo environments, integration documentation, sandbox tenants, API references and technical one-pagers. The playbook argues that buyers expect to evaluate a product technically and that, in the Scale phase, a Loom video and a sales deck no longer suffice. It adds that this infrastructure lets the go-to-market motion run asynchronously: "a well-built demo environment closes deals while you're in board meetings."